**What shape does the `config` of an MCP server have when I ask the TypeScript Agent SDK for server status?**

It has the type `McpServerStatusConfig`, which describes an MCP server's configuration the way `mcpServerStatus()` reports it. You meet it as the optional `config` field on each `McpServerStatus` object. Because servers connect over different transports, the type is a union that covers every MCP server transport type:

```typescript
type McpServerStatusConfig =
 | McpStdioServerConfig
 | McpSSEServerConfig
 | McpHttpServerConfig
 | McpSdkServerConfig
 | McpClaudeAIProxyServerConfig;
```

That gives five possible members: stdio, SSE, HTTP, SDK and claude.ai proxy configurations. Code that reads the reported configuration should allow for any of the five, and should also allow for `config` being absent, since the field is optional on `McpServerStatus`.